When `jwt_lifetime_too_long` appears on the Claude Console's Authentication events tab, an Idira Secure Workload Access JWT-SVID (the workload's SPIFFE identity token) has failed its Workload Identity Federation exchange, and either side can be adjusted. On the Idira side, lower the trust domain's `jwt.token_ttl`. On the Anthropic side, raise the federation issuer's maximum lifetime in the Claude Console. Anthropic's default is to reject JWT-SVIDs that last longer than `3600` seconds.